A small company sells a project-status assistant to freelancers. Each freelancer has a separate login for the services the assistant works with. The developer's prototype uses her own credentials for every run, which only ever reaches her own account. She needs each run to act with the credentials of the person who started it.

Vaults in Claude Managed Agents address this. Managed Agents is in beta and uses the `managed-agents-2026-04-01` header. Vaults handle authentication: they let a developer register per-user credentials when creating sessions.

The timing and the granularity both suit her product. Credentials are registered per user, so each freelancer has their own. Registration happens at session creation, so when a freelancer asks for a status report, her backend creates the session and uses vaults to register that freelancer's credentials.